**Q: How does the prior auth skill in anthropics/healthcare figure out what paperwork is missing from a request?**

That happens in Step 6, the Documentation Gap Check, of Subskill 1 (Intake & Assessment) in the Prior Authorization Review skill. It takes the documentation requirements of the matched coverage policy and checks each one against the clinical data extracted from the request. Every required document that isn't found becomes a gap with three fields: `what` names the required document, `critical` records whether it is critical, and `request` holds the specific text asking for it.

```python
gaps = []
for required_doc in policy_documentation_requirements:
    if not found_in_clinical_data(required_doc):
        gaps.append({
            "what": required_doc,
            "critical": determine_if_critical(required_doc),
            "request": specific_request_text(required_doc)
        })
```